**Q: Our developers already live in the AWS CLI, and I'd like Claude Desktop to use an AWS profile for Bedrock. Does everyone have to walk through `aws configure sso` by hand?**

They don't, because IT can push the AWS config file through device-management tooling. A named profile for Claude Desktop on 3P (third-party inference) with Amazon Bedrock takes three steps:

1. Install AWS CLI v2 on each device.
2. Define the profile in each device's AWS config file. That file is `~/.aws/config` on macOS and Linux, and `%USERPROFILE%\.aws\config` on Windows.
3. Set `inferenceBedrockProfile` to the profile's name in the managed configuration.

When the file arrives with the profile already defined, users skip `aws configure sso` entirely.